Audit logging for Claude's memory is available on Enterprise plans only. It records when owners turn org-level memory controls on or off, and standard conversation access logging applies to memory entries. Edits that individual members make to their own memory aren't logged. Separately from the logs, memory entries are included in standard conversation history exports.